At most 20 certificates come back per page when a tunnel's certificates are listed in the Claude API without a page size. A caller can raise that ceiling as far as 1000 through the optional `limit` query parameter of List Tunnel Certificates, as in the request below. The Tunnels API is a research preview, so the beta header is needed and changes can occur with no deprecation period.

```bash
curl "https://api.anthropic.com/v1/tunnels/$TUNNEL_ID/certificates?limit=1000" \
    -H 'anthropic-version: 2026-10-21' \
    -H 'anthropic-beta: mcp-tunnels-2026-06-22' \
    -H "Authorization: Bearer $ANTHROPIC_API_KEY"
```